**Optional directories in an Agent Skill folder**

`scripts/`, `references/` and `assets/` are optional directories that an Agent Skill can bundle beside its required `SKILL.md` file. In the open Agent Skills format, `scripts/` holds executable code, `references/` holds documentation, and `assets/` holds templates and resources.

```
my-skill/SKILL.md       # Required: metadata + instructions
my-skill/scripts/       # Optional: executable code
my-skill/references/    # Optional: documentation
my-skill/assets/        # Optional: templates, resources
```

A skill folder may also include any additional files or directories.